Viktor administers the build servers where his company runs Claude Code sessions on its own hardware. A product team asked whether the setup they had made for Claude Tag could run on those servers too. His fleet mixes Linux and Windows hosts, so he needed to know which ones qualified.

Claude Code 2.1.353, released December 18, 2026, added self-hosted runner support for Claude Tag configurations on self-hosted environments. The support comes through this command:

```bash
claude self-hosted-agent-proxy
```

Two conditions came with it: the feature was released as a public beta, and it was released for Linux. Viktor therefore picks a Linux host for the team's environment, confirms with `claude --version` that it has 2.1.353 or later, and tells the team that they are using a beta.